**The `prompt`, `repositories` and `environment` parameters at claude.ai/code**

The claude.ai/code URL, which starts Claude Code cloud sessions, accepts three query parameters that prefill a new session:

| Parameter | Alias | What it does |
| :- | :- | :- |
| `prompt` | `q` | Puts text in the input box |
| `repositories` | `repo` | Preselects a comma-separated list of `owner/repo` slugs |
| `environment` | | Preselects an environment, given by name or ID |

Every value has to be URL-encoded before it goes into the link.